`speed: "fast"` is the Claude API request setting for fast mode, and its wind-down differed between two Opus models. From June 29, 2026, `claude-opus-4-6` (Claude Opus 4.6) accepted the setting without an error but ran at standard speed and standard rates. For `claude-opus-4-7` (Claude Opus 4.7), fast mode was deprecated on June 25, 2026, with removal set for July 24, 2026, after which such requests would return an error. In both cases the migration target was Claude Opus 4.8.